`withBody()` on the response is one of two remedies for an Anthropic PHP SDK middleware that has read a response body. Returning `$response->withBody(...)` with a new body leaves the SDK something it can decode. The alternative is to rewind the body that was read. Middleware, the code that runs around each HTTP request, must do one or the other after reading. Streaming bodies are different: they can't be rewound, so the middleware has to pass them through unread.